`response.content` includes the `compaction` block whenever threshold compaction (Claude Messages API, beta) has summarized the conversation. That block must go back to the API on subsequent requests for the conversation to continue with the shortened prompt. Appending the entire content list is the simplest method in the Python SDK, followed by the next user message and another call with the same beta and edit:

```python
messages.append({"role": "assistant", "content": response.content})
messages.append({"role": "user", "content": "Now add error handling"})

response = client.beta.messages.create(
    betas=["compact-2026-01-12"],
    model="claude-opus-5-6",
    max_tokens=16000,
    messages=messages,
    context_management={"edits": [{"type": "compact_20260112"}]},
)
```